# Worked example: a stubborn bug in Claude Code, from screenshot to pull request

A developer has tried twice to fix a crash and failed both times. The application shows an error dialog about a null reference. This session in Claude Code, Anthropic's AI coding agent, takes the bug through four steps.

**Step 1: Raise the effort level.** A bug that has already won twice calls for a careful answer instead of a fast one. Before describing the problem, the developer types:

```
/effort max
```

This command sets reasoning depth to the top of the scale. Claude spends more time, explores more branches, and produces an answer that is more likely to survive scrutiny. The developer reserves the setting for problems where a wrong answer would cost an afternoon.

**Step 2: Show the error.** Instead of typing out what the dialog says, the developer takes a screenshot and drags it into the terminal, then asks "what's wrong here?" Pasting from the clipboard with Ctrl+V works too. The developer is on macOS, where the shortcut is still Ctrl+V and not Cmd+V.

**Step 3: Test without waiting.** Claude makes a fix, and the full test suite takes four minutes. Background execution has to be requested explicitly, so the developer writes:

```
run the tests in the background
```

The conversation continues with "while that runs, walk me through the auth module."

**Step 4: Hand off the git work.** Once the tests pass, the developer stays in Claude Code and does not switch to a git client:

```
commit this with a good message and open a PR
```

Claude Code covers the whole git flow, which includes commits with conventional messages, branches, and pull requests with summaries.